**`request_too_large` and how it differs from `invalid_request_error`**

`request_too_large` is the error type that Claude Managed Agents (beta) endpoints return, with HTTP 413, when the request body exceeds the maximum allowed size. It concerns size. Problems of form are reported under another type: `invalid_request_error`, with HTTP 400, applies when the request was malformed or when required parameters were missing. Either name appears in the inner `error.type` field of the JSON error body.